Midway through a long refactor, Obinna, who builds internal dashboards, wonders why one helper function exists at all. He hesitates to ask, because he doesn't want to pull Claude off the refactor. He is also tired of flipping between windows to see the conversation, the changes, and his shell.

Both problems have an answer in a Claude Desktop Code tab session. A **side question** uses the session's context without derailing it, so he can ask about the helper and leave the refactor on course. For the window juggling, the session lets him arrange panes side by side: the chat, the diff, the browser, the terminal, and the file editor. Obinna places the diff next to the chat and keeps the terminal in view beside them.